Uploading each transcript to slow object storage takes a radio network's archiving service a few seconds, and only afterwards does it reply. Producers wait for that upload on every Claude request, even though the service never blocks anything.

The order is backwards. The service is an always-allow server for Inference hooks (Claude Enterprise organizations only), and enforcement adds the server's round trip to the latency of every governed request. It should send the allow verdict first and persist the frame, the payload Anthropic posted, afterwards. Answering first keeps that work out of the user's critical path.

In a Python `BaseHTTPRequestHandler`, after reading the body into `frame` and sending the 200 status and headers:

```python
self.wfile.write(b'{"action": "allow"}')
upload_to_storage(frame)  # your own function, called after the reply
```

Replying early also avoids the verdict timeout, which is 5,000ms by default. A timeout counts as a webhook failure.